**Q: I'm removing a service account from one of our workspaces through the Claude Platform Organization API. My Admin API key should be enough for that, shouldn't it?**

No. Admin API keys are not accepted by Delete Service Account Workspace Member, the endpoint that removes a service account's membership in a workspace:

```
DELETE /v1/organizations/workspaces/{workspace_id}/service_accounts/{service_account_id}
```

The call requires an OAuth access token that carries the `org:admin` scope. You can obtain such a token in two ways: from a workload identity federation (WIF) rule, or by logging in with this command:

```
ant auth login --scope org:admin
```

Put the workspace's ID and the service account's ID into the path, and authenticate with the OAuth token in place of the Admin API key.